The `/brief` skill, part of the legal plugin in Anthropic's anthropics/knowledge-work-plugins repository, describes three situations it is meant for. The first is the start of the working day, when a user needs a scan of legal-relevant items across email, calendar and contracts. The second is research on a specific legal question across internal sources. The third is a developing situation that needs rapid context, with a data breach, a litigation threat and a regulatory inquiry given as examples.